Why does one line appear thousands of times in a comic shop's PHP web log but only once in its Ruby background worker's output?

```text
Anthropic: ANTHROPIC_API_KEY and ANTHROPIC_AUTH_TOKEN are both set. Using ANTHROPIC_API_KEY.
```

The Anthropic PHP and Ruby SDK releases for API version `2026-10-21` emit this warning when the code passes no credential to the client and both environment variables are set. Each SDK warns once per process. Ruby writes to standard error through `Kernel#warn`. PHP writes with `error_log()`, and on a web server once per process means once per request, which explains the volume.

In both languages the API key is the credential that gets sent. PHP's `authToken` property is empty, and Ruby's `client.auth_token` is `nil`. Unsetting whichever variable the shop does not use stops the message.